One weekend was enough for a business analyst's visit to a food bank to turn into a working prototype, beginning with a conversation in Claude voice mode as he drove home. Under 12 hours was enough for a technical support team member's first pull request, prepared with Claude through Slack, to reach production. Anthropic's case study reports both episodes from the same organization, FreshTrak's maker Mid-Ohio Food Collective.